**Logging which models ran and why each one refused**

*For our dashboards I'd like one log line per Claude API call that shows the chain of models and the reason for each refusal. Is there a single field for that in server-side fallback?*

It takes two parts of the response. Server-side fallback (beta `server-side-fallback-2026-07-01`) retries a refused request on another model, and it reports the sequence and the reasons separately. `usage.iterations` lists each model that ran, in order. The `fallback` content blocks carry the category of each refusal. Join the two for your log line.

One case has no block: when sticky routing sends a turn straight to the fallback model, no model declined. You can recognize that turn by its `fallback_message` entry.